**Q: We only deploy 5-series Claude models. Which exact IDs work with computer use?**

Thirteen Claude 5 generation models are listed as supporting the computer use tool, which lets Claude take screenshots and operate a mouse and keyboard:

- Opus: `claude-opus-5-6`, `claude-opus-5-5`, `claude-opus-5`
- Sonnet: `claude-sonnet-5-6`, `claude-sonnet-5-5`, `claude-sonnet-5`
- Haiku: `claude-haiku-5-5`
- Fable: `claude-fable-5-2`, `claude-fable-5-1`, `claude-fable-5`
- Mythos: `claude-mythos-5-2`, `claude-mythos-5-1`, `claude-mythos-5`

Appearing on this list doesn't mean that a model takes every version of the tool, because the accepted version varies by model. Claude Opus 5.5 on the Claude API, for instance, accepts only `computer_toolset_20260801` and answers earlier versions with a 400 error.